The Configure page is where members tailor how Claude Tag (Claude in Slack) works in one channel. It lives on claude.ai, and there are two ways to reach it. One is the **Configure** link in the footer of any reply Claude posts in the channel. The other is to send `@Claude !configure` in the channel, and Claude answers with a link. Editing is open to anyone who is both in the channel and a member of the Claude organization, unless an admin has restricted editing to admins.